**The first mention after a Claude Tag removal**

A mention of Claude in a removed Slack channel sets the channel up again in Claude Tag, provided the channel inherits Claude being on, such as from its Slack workspace. The new setup has a new ID and no settings of its own, and none of the deleted memory comes back. Requests that use the old ID return `404`. Removal itself is available in claude.ai to an organization owner and through the Claude Tag API, a beta for Claude Enterprise organizations only.